The IT director of a regional museum wants ticket sales to reach the finance system through Celigo. Her board asks for a plan before anyone starts building, and she does not want test resources appearing in the account while the design is still being discussed.

The `/celigo-plan-integration` command in the Celigo plugin for Claude fits that stage. It plans a new Celigo integration from requirements, namely the systems, the data, the schedule, and the error handling, and it produces a bottom-up build order. The command is design only and creates nothing, which meets her condition. She describes the ticketing and finance systems, the sales data, how often it should move and how failures should be handled, and the result is a plan with an order for building the pieces.